**Can I avoid handwriting JSON schemas for Claude tools in TypeScript?**

Yes, if you use the tool runner, a beta feature of the Claude TypeScript SDK that runs the tool loop for you. Its recommended helper, `betaZodTool()`, describes each tool with a short schema in Zod, a TypeScript library for declaring and validating the shape of data. The helper needs Zod 3.25.0 or later (`npm install zod`).

```typescript
import { betaZodTool } from "@anthropic-ai/sdk/helpers/beta/zod";
import { z } from "zod";

const getWeather = (city) => `${city} today: 34F, snow flurries`;

const weatherTool = betaZodTool({
  name: "get_weather",
  description: "Get today's current weather for a city.",
  inputSchema: z.object({
    city: z.string().describe("The city to check"),
  }),
  run: async ({ city }) => getWeather(city),
});
```

That Zod schema does two jobs. It stands in for the handwritten JSON schema, and it also validates the input that Claude sends to the tool.